`mcp_server_name_invalid` is the error code on a 400 response from the Claude Messages API when a Model Context Protocol server name fails a check in the MCP connector (beta). The check applies on Claude Opus 5.6 and Claude Sonnet 5.6. It rejects a name that is empty, is too long, or contains an unsupported character, such as the colon in `localhost:8080`. Names inside `mcp_tool_use` blocks (the content blocks recording MCP tool calls) that you send back are checked too. The error message gives the limits.